# Version notes: directory and trust behavior across Claude Code releases

Several Claude Code messages about directories and workspace trust behaved differently in earlier releases. Workspace trust is the approval you give a directory by accepting the trust dialog that `claude` shows there. When a fix doesn't seem to apply, compare your installed version with these thresholds.

**v2.1.214.** Before this release, starting Remote Control server mode with `claude remote-control` (alias `claude rc`) in your home directory printed the generic advice to run `claude` there first and accept the dialog. That advice can't succeed, because trust for the home directory is never saved. Later releases print a message that names the home directory and points you to a project directory.

**v2.1.261.** Earlier releases printed `couldn't be resolved to a real location, so its skills, commands, and agents weren't loaded` for every `/add-dir <subdirectory>` whenever the working directory was on a `/net/<host>` automount. Claude Code deliberately doesn't resolve paths there. The directory itself was fine, and no number of retries helped.

**v2.1.284.** Until this version, `claude remote-control` never asked whether to trust a directory, even when it ran in a terminal. From this version it can show a `Trust <directory>?` question when a terminal is available.

**v2.1.309.** Before this release, `claude ultrareview` didn't accept `--trust-workspace`, the flag that trusts a folder for one run in a script or CI job:

```bash
claude ultrareview --trust-workspace
```

A job that relies on this flag needs v2.1.309 or later, and the flag belongs only on code you trust, because git and Claude Code can then run programs named in the folder's git configuration and project settings.